Listing an advisor's CAISey threads, reading them back or continuing one are all off limits as ways for Claude to track down an ID when the advisor asks to see a page cited to CAIS. Both values that the lookup needs, the session ID and the citation ID, must be taken only from the document that carries the citation and its session link. This restriction is the first step in `providers/cais/cited-pages.md`, the cited-pages rules of Anthropic's Claude for Financial Advisors plugin.